**What sensitivity label blocking evaluates**

Sensitivity label blocking, a beta for Claude Enterprise plans, only compares the labels on Microsoft 365 content with the organization's list of blocked Microsoft Purview labels. It doesn't evaluate Microsoft Purview data loss prevention policies. Policies set for Microsoft Copilot aren't evaluated either. The feature limits what Claude can work with and leaves people's access in Microsoft 365 unchanged, so they can still open the content there.